# Timeline: From Authentication to Audio in the Zoom Linux Transcription Bot

Two callbacks drive the C++ bot in the Zoom plugin for Claude's "Transcription Bot (Linux)" guide. A callback is a delegate method that runs when the Zoom Meeting SDK for Linux reports an event.

**First, authentication returns.** When `onAuthenticationReturn` receives `AUTHRET_SUCCESS`, the bot builds its join request as a user without login. Video is switched off because the bot has no need for it, audio stays on because transcription depends on it, and the OBF token (used to join external meetings) goes into `app_privilege_token`.

```cpp
JoinParam join_param;
join_param.userType = SDK_UT_WITHOUT_LOGIN;
auto& params = join_param.param.withoutloginuserJoin;
params.meetingNumber = 1234567890;
params.userName = "Transcription Bot";
params.psw = meeting_password;
params.isVideoOff = true;
params.isAudioOff = false;
params.app_privilege_token = obf_token;
meeting_service->Join(join_param);
```

**Second, the bot is in the meeting.** The `IMeetingServiceEvent` method `onMeetingStatusChanged` reports `MEETING_STATUS_INMEETING`. The bot fetches the recording controller, checks whether it may record, and starts raw recording, which is the call that enables raw data access.

**Third, audio is subscribed.** With recording started, the bot takes the raw audio helper, confirms it is not null, and subscribes a `TranscriptionAudioDelegate`. Error checks are omitted from this excerpt:

```cpp
auto* record_ctrl = meeting_service->GetMeetingRecordingController();
SDKError can_record = record_ctrl->CanStartRawRecording();
SDKError err = record_ctrl->StartRawRecording();
auto* audio_helper = GetAudioRawdataHelper();
SDKError audio_err = audio_helper->subscribe(new TranscriptionAudioDelegate());
```

**Finally, audio flows onward.** In the guide's architecture, the bot on Linux/Docker passes a raw PCM stream at 32kHz, 16-bit to the transcription service (AssemblyAI), and the transcript is stored. Storing it is the third accompanying step, after obtaining the OBF token by REST API and calling `StartRawRecording`.